**We run the Claude apps gateway, and the AWS role we need belongs to a different account. Can a `mantle` upstream use it?**

Yes, as of Claude Code 2.1.318. That release added `assume_role` on `mantle` upstreams of the Claude apps gateway. The changelog names two purposes for it. One is your case, where the upstream needs a role that lives in another AWS account. The other is per-developer AWS cost attribution, meaning that AWS costs can be attributed to individual developers. The 2.1.318 entry describes the addition for `mantle` upstreams specifically, so check that the upstream you are configuring is of that kind.